**Files that an agent worked on can remain on your infrastructure**

Removing a session or halting a deployment doesn't guarantee that the session's files are gone. If you run self-hosted Claude Managed Agents on Kubernetes, a deleted session may leave its volume behind. If you use Docker Compose, the stack has to remove the host volume, and a stopped stack doesn't remove any; until then, any member of the host's `docker` group is able to read the contents, private repository clones among them. In both cases the data is the session's `/workspace`.